**A genealogy report lands in the "unexpected" branch**

A family history service loads hundreds of transcribed parish records into one conversation and asks for a long narrative. Its response handler, written for Claude Sonnet 4, compares the stop reason (the value saying why a response ended) against a fixed list and throws an exception on anything else. Since the move to Claude Sonnet 5.6, the largest families trigger that exception.

The unlisted value is `model_context_window_exceeded`. Claude Sonnet 5.6 stops with it when a response fills the context window. Code migrating from Claude Sonnet 4 needs that value added wherever it handles stop reasons.

With its own branch for `model_context_window_exceeded`, the service can recognize that the narrative ended at the context window limit, and flag the report as cut short rather than crash or deliver it as finished.